Hoping to watch everything live, the maker of a homework-help site passed the student's own message type along with the agent's when opening the stream. The request now fails with a 400 that names `event_deltas`.

In Claude Managed Agents (beta, header `managed-agents-2026-04-01`), the `event_deltas[]` query parameter picks which event types get live previews while the model is generating. A 400 naming it points to an unaccepted value, because only `agent.message` and `agent.thinking` are allowed. Removing `user.message` from the list fixes this request. In the Python SDK:

```python
with client.beta.sessions.events.stream(
    session.id, event_deltas=["agent.message", "agent.thinking"]
) as stream:
    for event in stream:
        print(event.type)
        if event.type == "session.status_idle":
            break
```

Over raw HTTP, the parameter is repeated once per event type. A request with more than 100 values also returns a 400.